Half the engineers on a genealogy research tool use Macs, and the shared setup script fails for all of them on its first line, `mkdir /workspace`. The same line succeeds on the team's Linux server.

The cause is macOS itself: its root volume is read-only, so `mkdir` can't create `/workspace`. A self-hosted worker for Claude Managed Agents (beta) doesn't depend on that path, which isn't its default. Give it a working directory that you can write to, such as a `workspace` folder in your home directory. With the `ant` CLI worker, the directory must exist before startup:

```bash
mkdir -p "$HOME/workspace"
ant beta:worker poll --workdir "$HOME/workspace"
```

Because the directory differs from `/workspace`, update the agent's system prompt so Claude can locate the skill files. Using memory stores on macOS takes another step: the macOS host has to be prepared first.